# How to write a tool description for Claude in the Messages API

In the Claude Messages API, a tool definition gives a tool a `name`, which Claude calls it by, and a `description`, plain text that you write for Claude to read. Whether Claude makes a tool call depends on its reading of the user's request and of each tool's description. No other part of the definition does as much, so write at least three to four sentences, and go longer when the tool is complex.

Work through four points. The quotations come from the `lookup_project_status` tool of Meridian, a fictional engineering consultancy.

1. **State what the tool does.** "Returns current facts about a single Meridian project: phase, schedule status, project lead, hours budgeted and consumed, deadline, site city, and client."
2. **Say when to use it, and when not to.** "Use this only when the user asks about a specific project by name or job number." Limits like this help Claude avoid calling the wrong tool.
3. **Explain what each parameter means.** This can include instructions for preparing inputs. Meridian writes: "if only a partial number is given (e.g. 'the 0142 job'), normalize it to the full MEG-YYYY-NNNN format before calling. Pass the fields parameter to fetch just the fields the question needs instead of the whole record."
4. **List what the tool doesn't return.** "This tool does not return permit or invoicing information. Use get_permit_status or get_billing_summary for those."

The last quotation also names the tools that handle permits and billing, so Claude is told which tool to use in place of this one.